**Private company handling in the S&P Global tear-sheet skill**

Private company handling in the S&P Global tear-sheet skill (anthropics/financial-services) starts from the fact that S&P Capital IQ (CIQ) includes private company data. Claude is told to query the same way as for public companies but to expect sparser results. It skips stock price, 52-week range, beta, stock performance, consensus estimates and trading comps. It leans into business overview, relationships, ownership structure and whatever financials are available, and it notes "Private Company" prominently in the header.